**What owners asked for, and what Claude for Small Business added**

Anthropic shaped a release of Claude for Small Business, its connectors and ready-to-run workflows for small companies, around what owners said on the spring Claude SMB Tour. That tour reached more than 1,000 owners across 10 cities, and two requests stood out in Anthropic's account.

The first was growth. Roughly a third of the owners asked for help with generating leads, answering inbound inquiries and writing proposals. Dan Ninerell, who founded Modern Classical Chefs in South Jersey, New Jersey, reported on the tour's first leg that proposals were already paying off for him: "I made $20,000 in the last month and a half using Claude to do these professional proposals."

The second was reporting, which many owners wanted handled for them day to day. The `/monday-brief` workflow, which an owner can also start by asking "give me my Monday brief", is a reporting workflow. Its single page shows the cash position, last week's sales compared with the prior week, pipeline movement, overdue invoices and three things needing the owner that week.

Other speakers on that leg talked about time and capacity. Pedro Rubio, Founder and CEO of Blackfyre GovCon in Washington, D.C., said, "What used to take me 120 hours now takes me five minutes." Cara Roellgen of KBSO Consulting, a 40-person firm in Carmel, Indiana, called Claude "an equalizer for small businesses, where we can do stuff as big as a 100 person, 200 person firm now." Bill Hood, co-founder of the five-person TruckingMBA in Chattanooga, Tennessee, said his team gives Claude the end goal: "It goes and tests, and 90% of the time it gets it right."